**Why effort tops out at `high` without thinking**

Turning thinking off caps the effort level at `high` on certain Claude models, whether the request uses thinking type `"disabled"` or `"between_tools"`. Going above that cap gets HTTP 400 from the Claude API, with an `invalid_request_error` such as `output_config.effort 'xhigh' is not supported when thinking is disabled on this model. Use effort 'high' or below, or enable thinking.` The two refused values of `output_config.effort` are `xhigh` and `max`. The limit applies to some models only, not to all of them.